The channel session in Claude Tag handles top-level Slack messages outside any thread. Claude replaces it with a fresh one after about an hour with no activity in the channel or its threads, or when the channel's configuration has changed since the session started. A session about a day old is also replaced, though Claude waits until the channel and the threads it's working in have gone quiet. These times are approximate and can change. Channel memory and the channel's history are unaffected; the only visible effect is that Claude no longer carries what the previous session had been working on.